**Delete a Message Batch on Claude Platform on AWS**

On Claude Platform on AWS, Delete a Message Batch (from the beta API reference) is called at the regional host `aws-external-anthropic.$AWS_REGION.api.aws`. The curl request is signed with SigV4 using AWS credentials, and it includes a session token header and an `anthropic-workspace-id` header. It deletes a batch only once processing has finished, so cancel an in-progress batch first.

```bash
curl https://aws-external-anthropic.$AWS_REGION.api.aws/v1/messages/batches/$MESSAGE_BATCH_ID \
    -X DELETE \
    -H 'anthropic-version: 2026-10-21' \
    --aws-sigv4 "aws:amz:$AWS_REGION:aws-external-anthropic" \
    --user "$AWS_ACCESS_KEY_ID:$AWS_SECRET_ACCESS_KEY" \
    -H "x-amz-security-token: $AWS_SESSION_TOKEN" \
    -H "anthropic-workspace-id: $ANTHROPIC_AWS_WORKSPACE_ID"
```